**Where do effort and inference geography go when I define an agent? I can't find top-level fields for them.**

They belong inside `model`. In Claude Managed Agents, `agents.create()` accepts `model` in two forms: a bare Claude model ID string, or an object that takes `id`, `speed`, `effort` and `inference_geo`. Use the object when you need those settings and the string when you don't. `model` is one of two required fields. The other is `name`, a human-readable label of 1 to 256 characters. A TypeScript SDK call with only the required fields, using the string form:

```ts
const agent = await client.beta.agents.create({
  name: "Release Notes Writer",
  model: "claude-opus-5-6",
});
```